A Claude API request that reads 90,000 tokens from the prompt cache, writes 5,000 to it and sends 1,000 after its last cache breakpoint uses 6,000 tokens of the default input tokens per minute (ITPM) limit. The write (`cache_creation_input_tokens`) and the trailing input (`input_tokens`) are counted, whereas the read (`cache_read_input_tokens`) is not. This treatment, in which only uncached input consumes capacity, is called cache-aware ITPM.